**Miggo MCP server: tool names**

The Miggo MCP (Model Context Protocol) server in the Claude marketplace names its listed tools by one pattern: a resource type followed by a suffix. There are six resource types, `services`, `endpoints`, `third_parties`, `findings`, `vulnerabilities` and `dependencies`, and each has four tools ending in `_search`, `_get`, `_count` and `_facets`. For services, the set is:

```
services_search
services_get
services_count
services_facets
```

The other five resource types repeat the same four endings, giving names such as `findings_get`, `vulnerabilities_count` and `dependencies_facets`.